Maren administers Claude for a logistics company on the Enterprise plan. Over the past year, dozens of colleagues signed up for Claude on their own with their work email addresses. Her current approach is to message each person and ask them to shut their account down, and her spreadsheet of replies keeps growing.

On Enterprise plans, an organization can close every personal Claude account on its domain by claiming and migrating the accounts on that domain. That replaces Maren's one-by-one requests with an action taken by the organization. The procedure is covered in the Claude Help Center article "Claim and migrate accounts on your domain." Maren can first see which existing accounts are tied to her verified domain: she opens Organization and access at claude.ai/admin-settings/organization and clicks "Domain memberships" in the Domains section.